Four defaults apply to settings omitted from the update that migrates a Claude Managed Agents (beta) agent from `coordinator` to `multiagent_20261001`:

* `advisor`, the model consulted for guidance: disabled.
* `subagents.predefined_agents`, the agents you list for delegation: empty.
* `workflows`, the ability to start workflow runs: enabled.
* `subagents.inline_agents`, the ability to define subagents: enabled.

Because this update replaces the whole `multiagent` block, the first two defaults remove things the agent had. Resend the agent list and the advisor to keep them. On Amazon Bedrock, `multiagent_20261001` and advisor models aren't offered.